Asset-comps, a skill in Anthropic's anthropics/life-sciences GitHub repository, gives every competitor found during its enumeration phase a category. There are six possible values:

```
same_target
target_specific_soc
baseline_soc
adjacent_mechanism
other_pipeline
withdrawn_failed
```

In these names, SOC stands for standard of care. The category is captured alongside the competitor's drug name, sponsor, target, mechanism class and development stage, and `withdrawn_failed` is the value for withdrawn, discontinued or failed programs.